**Worked Example: Preparing to Change an Unfamiliar System with the Glean Plugin for Claude**

Suppose an engineer has to add a feature to an internal system that another team built. She has the Glean plugin for Claude, and three of its skills and one of its agents match the stages of her preparation.

She begins with the overall picture. The codebase-context skill collects architectural context about an internal system, drawing on both code and documentation from across the organization. It is intended for understanding how a system is built, locating its repos or getting an overview, which is what she lacks at this stage.

Her feature has to call an internal API that she has never used. The find-examples skill suits this step, because it looks across internal repositories for usage examples of an API, library or code pattern. Its purpose is to show how other teams use such a thing before someone implements something new.

Next she wants to know what else depends on the code she will touch. The codebase-navigator agent moves through internal code repositories by way of Glean code search. It finds implementations, helps make sense of patterns and traces dependencies across systems.

Finally, she needs a reviewer. The code-owners skill identifies who owns a specific code area, who maintains it and who has expertise in it. It answers three kinds of question: who to talk to about a system, who to ask for a code review, and who has been actively working in a codebase. In her case the second question is the one that matters.